A records coordinator would like to see how a spreadsheet was marked in Microsoft's labeling system at the moment it was attached to a Claude chat. The Claude Compliance API reports this in the `purview_sensitivity_labels` field of chat file metadata, which gives the Microsoft Purview sensitivity labels that the file had when it was uploaded. The field takes one of five forms:

```
purview_sensitivity_labels: Found or NotApplicable or Unreadable or NotChecked or null
```

For one of her files it comes back null. That means no answer is available, for example because Anthropic had not enabled this field for her organization when the file was uploaded. It is also always null for a project file. A null therefore tells her nothing about whether the spreadsheet carried a label.